**I'm on a Team plan and can't find any way to run Claude Code cloud sessions on our own servers. Is that Enterprise only?**

No. Self-hosted environments for Claude Code, which run cloud sessions on hosts that you operate, are in public beta on both Team and Enterprise plans. The feature has to be switched on first, and that step belongs to someone with the Owner role. The Owner opens the **Cloud environments** admin page at claude.ai/admin-settings/cloud-environments and turns on **Allow self-hosted environments**. If you aren't an Owner yourself, ask one to enable that setting for your organization.